The claude-md-improver skill in Anthropic's CLAUDE.md Management plugin names four key principles of a great CLAUDE.md, the file that gives Claude Code project context. First, the file is concise and human-readable. Second, it has actionable commands that can be copy-pasted. Third, it contains project-specific patterns and not generic advice. Fourth, it records non-obvious gotchas and warnings.